**Where does the list of stages for a Managed Agents workflow run come from?**

It comes from the `phases` field of the `workflow_run.created` event. In a Claude Managed Agents multiagent session (beta), a dynamic workflow can declare phases, and `phases` lists them. Each entry has an `id`, a `name` and a `description`.

Save the list when the event arrives, keyed by `id`, because `workflow_run.phase_started` later identifies a phase by id and has no name. The list can be empty, so a progress display needs to work without it. Today it holds all of a run's phases, which run one at a time in list order, but the API doesn't promise that. Accept a started phase that isn't listed, and listed phases that never start.